**Skills missing right after signing in**

A user who starts Claude Code in the terminal, signs in with a claude.ai account partway through, and then looks for the account's skills won't find syncing under way yet. The download of claude.ai skills happens when a session starts, and the fix is to restart Claude Code. This restart step applies whenever the sign-in was done mid-session with `/login`.